**Our repo has thirty skills, some with helper scripts. How does a Managed Agents agent decide which one to open?**

It starts from a short description of each. When a Claude Managed Agents session in a cloud sandbox mounts a repository with the `github_repository` resource, the root `.claude/skills` directory is scanned at session start. For every skill discovered, the agent sees three things: the name, the description and the path in the sandbox. When a task matches a skill, the agent reads that skill's `SKILL.md` file, along with any scripts or resources that ship with it. A skill at `.claude/skills/release-notes/`, for example, is visible by name, description and path from the start, and its `SKILL.md` is read when a matching task comes up.